**`expect:` and `target: mock_calls` in plugin evals**

`expect:` is a frontmatter block in an MCP mock file for Claude Code's `claude plugin eval` (v2.1.269 or later). It guards the mocked tool's input: a call that violates it aborts the run with score 0, and the reason is recorded. A case can therefore assert what the plugin asked the server to do. For grading the mocked calls themselves, give a grader (a pass/fail check on the run) `target: mock_calls`.

```markdown
---
expect:
  title: string
  priority: [low, medium, high]
---

Created issue #4821: {{input.title}}
```